Preinstalling is an option for the two programs that a Claude Desktop SSH remote session runs on a host: the remote server and Claude Code. By default, Claude Desktop runs both from each SSH user's home directory. Preinstall them if hosts don't run programs from there, for example under a `noexec` mount or an application allowlist, or if the organization's policy has root install programs. Preinstalled programs work only on Linux hosts.